# Acceptance criteria: internal portal for EFS storage and case files

**Purpose.** The portal shows our customer-owned buckets for Enterprise Frontier Safeguards (EFS, beta) and links to Safety Case files in Google Cloud Storage. It uses the Claude Admin API, where an External Storage is Anthropic's record of a bucket.

1. **The list is complete.** The portal calls `GET /v1/organizations/external_storage`, which returns 20 records per page by default, newest first. It may request up to 1,000 with `?limit=`, and it fetches later pages by sending `next_page` back as `?page=`.

2. **The detail view reads one record** through the Python SDK:

   ```python
   client = anthropic.Anthropic()

   storage = client.beta.organization.external_storage.retrieve(
       "estrg_01SDCCSbTxrXDpWc1phhtcfK"
   )

   labels = {
       "pending_configuration": "Needs setup",
       "available": "Ready",
       "active": "Active",
       "draining": "Draining",
   }
   print(labels[storage.status.type])
   ```

3. **Labels match the Claude Console's Storage destinations.** Help text explains that Needs setup is a registered bucket awaiting activation and that Ready is an activated bucket without any workspace.

4. **Health is worded cautiously.** The portal reads `status.healthy` for `available` and `active` records and displays `false` as **Failed last check**. It presents `true` as "passed its latest check", never as "working", because the value can persist after the bucket fails. New objects under `slab/` remain the failure signal.

5. **Case links use the organization folder.** They point to `<organization ID>/review-cases/<id>.json` for cases and `<organization ID>/review-responses/<case_id>.json` for responses, where the folder name is our Anthropic organization ID.

6. **Write permission is narrow.** Responding requires creating files under `review-responses/`, and create access is limited to that folder.